"Voodoo constants" and Windows-style paths are the two things that the code and scripts of an Agent Skill for Claude should never contain. A voodoo constant is a value that has no justification, and the standard is that all values are justified. A Windows-style path is one written with backslashes, and the standard is that all paths use forward slashes, as in `reference/guide.md` or `scripts/fill_form.py`. Both prohibitions appear in the checklist that an author should verify before sharing a Skill.